**Blocking an Anthropic bot from a whole site**

To keep one of Anthropic's robots away from every page of a website, the owner edits the robots.txt file located in the top-level directory. An owner with several subdomains repeats the edit for each subdomain that should be opted out. With ClaudeBot, Anthropic's training-content robot, as the target, the entry pairs the bot's name with a site-wide `Disallow` directive:

```
User-agent: ClaudeBot
Disallow: /
```